**Q: Do I really have to wait until tomorrow morning to find out whether my Daily brief agent works? And where would I see that it couldn't read GitHub?**

There is no need to wait. In the Daily brief quickstart for Claude Managed Agents, `scripts/run.sh` checks a run without the schedule. It prints three things: the `session.error` events, the agent's last message, and the run records kept in the state memory store.

A source the agent could not read shows up among the `session.error` events. For example, you might see `mcp_authentication_failed_error` naming `github`.

To follow a run live instead, connect to its session by ID:

```
ant beta:sessions connect <id>
```